**Halting Claude's pushes and posts to a pull request**

Suppose Claude is in the middle of a turn during a Claude Code watch, the continuing pull request work that `/ship` or `/steward` starts, and you want it to stop. Ending the watch doesn't interrupt that turn, so its commits and comments still arrive on the pull request. Pressing `Esc` is what stops the turn itself. The command that ends the watch is `/ship stop`, and it belongs at the prompt of the same session in which the watch is running.